Four people at a veterinary-clinic scheduling company need different levels of access to Claude, and the lead engineer has started hand-writing a permissions document for each one. The company uses Claude Platform on AWS, the Anthropic-operated Claude API reached through an AWS account, where AWS IAM (Identity and Access Management) controls access.

She can look at the ready-made options first. For common access patterns, AWS provides five managed IAM policies:

- `AnthropicFullAccess`
- `AnthropicReadOnlyAccess`
- `AnthropicInferenceAccess`
- `AnthropicLimitedAccess`
- `AnthropicSelfHostedEnvironmentAccess`

Anthropic's reference on IAM actions for Claude Platform on AWS lists what each policy grants, so she should compare those actions with what each person does. Where none of the five fits, a custom policy in standard IAM syntax can allow or deny specific actions on specific workspaces. Those actions follow the pattern `aws-external-anthropic:<Action>`, such as `aws-external-anthropic:CreateInference`.